**People in our channel correct Claude Tag all week, and nobody remembers to ask it to save the fixes. Can that be put on a schedule?**

Yes, with a routine, a recurring instruction you give Claude in the channel. It can sweep the channel's corrections into proposed skill updates:

```text
@Claude every Friday, review what you got wrong in this channel this week and open one PR to the skills repo with the fixes.
```

This needs a skills repository that Claude has write access to. The result is a pull request that a person reviews and merges. Without a routine or a direct request, Claude Tag doesn't open skill pull requests.